**Worked example: checking a new Zoom MCP connection**

Suppose a developer has installed the partner-built Zoom plugin for Claude from anthropics/knowledge-work-plugins and follows its `zoom-mcp` skill to reach Zoom's hosted MCP server.

She begins by exporting her token:

```bash
export ZOOM_MCP_ACCESS_TOKEN="your_zoom_user_oauth_access_token"
```

Next she restarts the plugin, which makes Claude restart the bundled MCP server definition; enabling the plugin is the other option the quick start gives.

Her client then displays a tool labeled `zoom-mcp:recordings_list`. That prefix is expected, since some MCP clients namespace server tools in the UI. The skill holds the raw names to be authoritative, so she checks for all four: `search_meetings`, `get_meeting_assets`, `get_recording_resource` and `recordings_list`. Because her client also exposes raw protocol inspection, she consults `tools/list`, the authoritative source for discovery.

With the tools visible, she runs the skill's suggested first call:

```text
recordings_list
  userId: "me"
  from: "2026-03-01"
  to: "2026-03-06"
  page_size: 10
```

Before moving on to semantic search, she looks at her Zoom account settings. The skill notes that useful results from semantic meeting search, meeting assets and recording-content retrieval depend on AI Companion features like Smart Recording and Meeting Summary. Turning those on does not finish the job, because the required OAuth scopes are still needed alongside them.